**Handler errors in `ActionsManager.executeAction()`**

`executeAction()` wraps the handler call in a try/catch in the email-agent demo's TypeScript `ActionsManager` (anthropics/claude-agent-sdk-demos, Actions Specification v2). A handler is the async function that carries out a one-click action. If it throws, the error is not rethrown: the method builds a failed `ActionResult`, reports it through `context.log` at the `"error"` level, and still writes the execution, error message included, to the log file.

```typescript
} catch (err) {
  error = err.message;
  result = {
    success: false,
    message: `Action failed: ${error}`
  };
  context.log(`Action failed: ${error}`, "error");
}
```